With a trade show approaching, the team behind a 3D-printing troubleshooting chat on the Claude API has plenty of money for speed tests and very few hours. Their plan lists a single dollar total, written on day one.

Two things are missing from it. The budget of a measured latency search, in which many changes are compared on an eval, can bind in dollars or in minutes, and the plan says which of the two is the binding limit. For this team it is minutes, so that is what the plan should state.

The price also isn't fixed once. The search runs in stages, and the developer re-prices the plan from what each stage cost, so the figure for the remaining work rests on spending that has already been measured.